**Q: I already linked Google Drive and Confluence in Claude.ai. I assume the PowerPoint add-in is a separate thing and I have to set them all up again from scratch?**

No, that repeat setup isn't needed. Any connectors that you have set up in Claude.ai carry over to the Claude for PowerPoint add-in. Connectors are the integrations with tools like Google Drive, Notion or Confluence that let Claude read from and write to those platforms directly. Because yours are already configured in Claude.ai, Claude for PowerPoint can use your Google Drive and Confluence connections to bring context into the deck you are building.